**The multi-step plugin workflow pattern**

The multi-step plugin workflow pattern, from the plugin-dev plugin's command-development reference, chains three steps in one Claude Code plugin command: running a prepare script, loading a config file chosen by the first argument `$1`, and running an execute binary. It sets `allowed-tools: Bash(*), Read` and finds every file through `${CLAUDE_PLUGIN_ROOT}`, the plugin's absolute path.

```markdown
---
description: Complete plugin workflow
allowed-tools: Bash(*), Read
---

Step 1 - Prepare: !`bash ${CLAUDE_PLUGIN_ROOT}/scripts/prepare.sh $1`
Step 2 - Config: @${CLAUDE_PLUGIN_ROOT}/config/$1.json
Step 3 - Execute: !`${CLAUDE_PLUGIN_ROOT}/bin/execute $1`

Review results and report status.
```

The variable also combines with several positional arguments:

```markdown
Run: !`${CLAUDE_PLUGIN_ROOT}/bin/process.sh $1 $2`
```